**Making a Claude Tag instruction permanent**

Claude Tag decides for itself what to save to a Slack channel's memory, so something said in passing may not be kept. To make an instruction permanent, state explicitly that Claude should remember it:

```text
@Claude remember for this channel: changes go to acme/data-pipeline, never acme/website, and run the lint check before opening any pull request.
```

This message names the repository to use, the one to avoid, and a step to run first.